**Besides the agent code, what ships in Anthropic's re:Invent 2025 long-horizon agent repo? Frontend starter, infra?**

Both are there. The archived Long-Horizon Coding Agent Demo repository includes `frontend-scaffold-template/`, a scaffold built on React, Vite and Tailwind. Its `infrastructure/` directory holds a CDK stack covering ECR, S3, CloudFront and IAM. UI design guidance is in `prompts/FRONTEND_AESTHETICS_GUIDE.md`, and the `Makefile` contains all management commands, such as `make deploy-infra` and `make reset`. If you adapt any of it, the README warns that it is a starting point, not a production-ready template, and advises reviewing the IAM policies, the agent's command allowlist and the test-verification gates against your own threat model before deploying to an account with real workloads or data.